**Practice problems: matching Claude models to hosting on Microsoft Foundry**

Claude in Microsoft Foundry has two hosting options. Both are Anthropic-operated services: Hosted on Azure runs inference on Azure infrastructure, and Hosted on Anthropic runs it on Anthropic infrastructure. Try each problem before reading its answer.

**1. List the models that can be deployed either way.**
There are eight: `claude-opus-5-5`, `claude-opus-5`, `claude-opus-4-8`, `claude-sonnet-5-6`, `claude-sonnet-5-5`, `claude-sonnet-5`, `claude-haiku-5-5`, and `claude-haiku-4-5`.

**2. Name a model that is offered only as Hosted on Azure.**
No such model exists. Anything with an Azure-hosted version also has an Anthropic-hosted one, though the reverse does not hold.

**3. Can Claude Opus 4.7 or Claude Sonnet 4.6 be Hosted on Azure?**
Neither can. `claude-opus-4-7` and `claude-sonnet-4-6` are Hosted on Anthropic only, as are `claude-opus-5-6`, `claude-opus-4-6`, and the deprecated `claude-opus-4-5`. Claude Opus 5.6 carries a second condition: it is a Covered Model, meaning it requires 30-day data retention unless you qualify for zero data retention.

**4. Which Claude Fable or Claude Mythos version has an Azure-hosted option?**
None does. `claude-fable-5-2`, `claude-fable-5-1`, `claude-fable-5`, `claude-mythos-5-2`, `claude-mythos-5-1`, and `claude-mythos-5` all run on Anthropic hosting only. Availability of the Mythos models is limited, and Claude Mythos Preview is a research preview restricted to invited customers.

**5. A 400,000-token prompt must go to an Azure-hosted Haiku model. Which one fits?**
Claude Haiku 5.5 fits, with its 1M-token context window. Claude Haiku 4.5 does not, because it is one of two Foundry models capped at 200k tokens. The other is the deprecated Claude Opus 4.5.